Access Transparency is a Claude Platform capability that gives an organization an audit record of human access to its data by Anthropic personnel. Anthropic staff access customer content only under defined conditions, and Access Transparency is designed to make that access visible to the customer. The records are delivered through the Compliance API, where they show up as activities in the organization's Activity Feed. The capability is available to eligible customers.